**Q: My guess is that Shortcut routes between several model vendors in production and keeps tuned prompts for each. Do I have that right?**

No. According to Anthropic's case study, Fundamental Research Labs tested multiple model providers against its benchmark pipeline, and Claude then became the only model in production for Shortcut, its AI spreadsheet tool. A key factor was how little adaptation Claude required. Other models needed rounds of prompt engineering and benchmarking to work around model-specific behavior, while swapping in Opus needed none; the move to Claude Opus 4.6, for instance, was made with no prompt changes. Nico Christie, who leads Shortcut, said, "There's very little Claude-specific prompting we have to do."